**Neither linked nor unlinked: what to do with a value you can't place**

Guessing "linked" or "unlinked" is the wrong move when a Linked billing response gives your code nothing it can classify. Record the link state as unknown in two cases: `connection_status` is `null`, or its `type` isn't one you handle. An unfamiliar revocation reason goes elsewhere: file it under `other`, the handling for any unrecognized `last_revoked_reason.type`. Linked billing runs on Claude Platform OAuth, prerelease software offered as a Beta Service, where endpoints, parameters, and behavior can change.